Leadership at an engineering firm wants every locally installed Claude Desktop add-on paused while the team reconsiders which ones to keep, including those already approved. Mirela, an Owner on the firm's Enterprise plan, starts removing approved items one at a time and looks for something quicker.

**Block all desktop extensions** fits. Desktop extensions are local MCP servers that members install in Claude Desktop, and this control turns them off for members, even the ones on the organization's allowlist. It is in beta, is offered on Enterprise plans, and needs Claude Desktop 4.29.0 or later. Mirela selects it in **Organization settings > Connectors** after turning on the allowlist toggle.

When Claude Desktop next receives the setting, installed extensions stop working and the extension directory is hidden. The block covers accounts in the organization, so a personal account signed in on the same computer is unaffected.